**The macOS Developer Tools allowlist (gate 3)**

The macOS Developer Tools allowlist is gate 3, the last of three required settings that the debug command of Anthropic's `claude-for-msft-365-install` plugin gives for inspecting the Claude Office add-in with Safari Web Inspector. It applies on macOS Sonoma and later. To open it, go to System Settings → Privacy & Security → Developer Tools and toggle **Terminal** on. Without that toggle, Safari's Develop menu shows *"No Inspectable Applications"* even when gate 1 (Office developer extras) and gate 2 (the Develop menu itself) are already open.